Whether Claude can open a launch plan in Drive while working in a Slack channel depends on the connections granted to that particular channel. A session running there reaches the external systems the channel was given by an organization admin, and those grants are made channel by channel. In Claude Tag, this per-channel setting is known as channel access. It describes channel sessions, since a one-to-one DM session reaches what the user's own account is connected to.